**`claude -p` on a repository you didn't write**

`claude -p` starts a non-interactive Claude Code run, which skips the workspace trust dialog and runs the hooks found in the repository's settings files. Hooks are handlers, such as shell commands, that execute automatically during a session. Before scripting it over someone else's repository, take one of three precautions: review the `.claude/` settings files, start with `--bare`, or turn hooks off for that run through `--settings`.

```bash
claude -p --settings '{"disableAllHooks": true}'
```